A technical lead at a language school gets a one-line message from a product manager: "Take the buttons off the Zoom window." She has to reply before anyone writes code.

For requests to remove default Zoom Meeting SDK buttons, the Zoom plugin (a partner-built Claude plugin in anthropics/knowledge-work-plugins) gives an answer pattern in its Component View UI customization reference. First, ask which exact controls the person wants removed and why: for user experience (UX) or for compliance. The question matters because removing all built-in controls is not always supported, and the two reasons lead to different answers.

The product manager says that beginners get distracted by Share and Participants. That is a UX reason, so the reference says to prefer supported `customize` options, set through `client.init({ customize: { ... } })`. Where those options fall short, she should set expectations about what is and isn't controllable.